**Trimming top results before the model answers**

After document summaries have been scored against a query, the highest-ranked K results can be refined and compressed once more. The purpose is to hand the model only the most concise and relevant information before it answers. A pipeline may skip this pass and go straight from relevancy scoring to the answer. In the Claude Cookbook's "Summarization with Claude" guide, published August 7, 2024, this optional pass within the Summary Indexed Documents approach to Retrieval-Augmented Generation is called reranking.